**Decision guide: does "What If the Scaler Built This" match the question at hand?**

Lex from SigmaStudioz made a plugin called "What If the Scaler Built This", which appears in the Claude marketplace on claude.com. Its listing describes one purpose, which is to change the scale of a plan before committing to it. The table below pairs questions a planner might have with the part of the listing that speaks to each.

| Question about a plan | What the listing names |
|---|---|
| How small can a real trial be while still being able to fail? | The smallest real test that can fail |
| How many times larger can this get before it stops working? | The multiple at which the plan breaks |
| Can the rollout be divided up? | Isolated parts rolled out in waves |
| What if automation that acts alone runs away? | A runaway check |

**When the plan involves automation that acts alone.** The last row is the relevant one. By the listing's account, blast radius is one of the things the runaway check takes into consideration. The term generally refers to the extent of what a failure affects.

**When the timing is in question.** The listing places all four examinations before the commitment, so they concern a plan that has not yet been committed to.

**When choosing what to add.** There is no set of components to pick from, because the plugin contains exactly one skill, `what-if-the-scaler-built-this`. The small test, the breaking multiple, the waves and the runaway check all appear in the description of that same skill.